A bicycle manufacturer's developer pastes the company-wide tone guidance into every Slack channel's Claude configuration, fearing that channel text would wipe it out. She also assumes a pilot in the warranty channel requires enabling Claude for the whole workspace.

Neither precaution is needed. In Claude Tag (Claude as a teammate in Slack), each setting follows its own inheritance rule, and these two differ:

- **On or off:** a channel can turn Claude on while its workspace keeps Claude off. The warranty pilot can run alone.
- **Instructions:** a channel's instructions add to its workspace's. A workspace holding "Keep answers brief." and a channel holding warranty guidance give Claude both.

She can store shared guidance once on the workspace and only the specifics on the channel, using the Claude Tag API, a beta available to Claude Enterprise organizations only.